VS Code users of Claude Code are now notified in more situations that an edit was not applied after they closed its proposed diff. They can also read each plugin's installed version on its row in Manage plugins, and they are warned if a side bar `/rewind` restore halts a self-paced `/loop`. All three arrived in Claude Code 2.1.332.